Arjun prefers a single file because it is easy to search, so his Claude Code plugin skill for database migrations lives entirely in one long document. A teammate questions the choice, and he asks what harm it does.

According to plugin-dev's skill-development skill, one oversized SKILL.md is a mistake: it bloats context when the skill loads, and the detailed content comes along every time whether needed or not. Its bad example is an 8,000-word SKILL.md holding everything. The good example splits that material:

```
skill-name/
├── SKILL.md  (1,800 words - core essentials)
└── references/
    ├── patterns.md (2,500 words)
    └── advanced.md (3,700 words)
```

This is progressive disclosure: the core loads when the skill triggers, and files in references/ load only when needed. Arjun keeps the essentials in SKILL.md and moves patterns and advanced material out.